**Early literacy and upper grades compared in the k12-lesson-plan-creation ELA reference**

Anthropic's `k12-lesson-plan-creation` skill treats a kindergarten phonics lesson and an eighth-grade reading lesson alike in one respect and differently in several others, according to its ELA reference in the anthropics/k12-teacher-skills repository.

The shared feature is the ending. At every grade, the Lesson Sequence closes with an exit ticket, a short check placed under its phase header by `from_shared:exit_ticket`. It is always one item, and that item goes after the most demanding inference or application in the standard.

| Grade band | Exit ticket format | Student documents |
|---|---|---|
| K-2 phonics | Word-reading plus word-spelling | Often none for RF.\*.2 or RF.\*.3 phonics warm-up lessons |
| K-2 comprehension | Oral or simple written check | Often none for a listening-comprehension lesson |
| 3-5 | Text-dependent question requiring evidence | `student_materials` for reading and writing lessons |
| 6-12 | The same kind of question, or a self-assessment returning to the Launch quick-write | `student_materials` for reading and writing lessons |

The reason a K-2 phonemic-awareness or oral-language lesson often lacks `student_materials` is practical: children are holding response cards, or holding nothing. The skill asks Claude to make the absence explicit, noting it on the plan's Materials line and again when writing to the teacher.

For reading and writing lessons in grades 3 to 12, `student_materials` is emitted, and a reproduced anchor text adds a `source_packet` document made up of `from_shared:passage` and nothing more. The quick-write option, in which students revisit what they wrote during the Launch, the opening phase, is offered only from grade 6 upward.